Grant applications at a nonprofit funding portal come with a budget sheet, a project plan and letters of support. The portal's developer has one agent read all three parts in sequence, and she wishes that each part could be examined separately and at the same time.

Multiagent orchestration in Claude Managed Agents (beta, header `managed-agents-2026-04-01`) fits this design. One agent coordinates with other agents inside a single session to complete complex work. The agents can act in parallel, and each has its own isolated context, so the one reading the budget holds none of the letters. This isolation and parallelism help improve output quality, and they can also shorten the time to completion. She sets it up through the `multiagent` block of the agent's definition.